If a Claude Platform or Claude Enterprise organization's IP allowlist (beta) shuts you out, either the list or your network can change. To change the list, get an admin or owner on an allowed network to add the address you're using; Claude Enterprise limits this to owners and primary owners. To change networks, join one that is already listed, like your VPN or office connection, then reload the page or, if it is shown, click **Try again**.